"Integrating Claude through our established technology infrastructure made everything easier," said Chief Data Officer Ben Flusberg in Anthropic's case study of Cox Automotive. His company had been an AWS customer for a long time, and it found that deploying generative AI was significantly streamlined by the way it reached Claude models, which was through Amazon Bedrock.